Tournament Bracket Maker, a plugin for Claude listed in the marketplace on claude.com, can deliver its printable bracket in either of two states. It can be left empty, so that it is filled in by hand. Alternatively, it can include byes, times, courts and the results so far. The listing puts it this way: "Empty to fill in by hand, or with byes, times, courts and the results so far."